**Questions about working efficiently in Claude Design**

*Does Claude Design have its own allowance?*
Not anymore. It previously had a weekly allowance apart from other limits. All design activity now counts toward your plan's shared limits, from the pool that also covers the rest of your work with Claude, including Claude Code.

*What uses more, and what happens when I run out?*
Complex projects with large codebases or many iterations consume more usage. After you hit your limits, Claude Design stays unavailable until they reset. People who have enabled usage credits can keep working past the included limits.

*How should I brief Claude?*
Import a full design system that covers styles, fonts, and components. Say early which screens matter: mobile, tablet, desktop, or a single one. Ask for the core layout and content before interactions, edge cases, and polish.

*What does useful feedback look like?*
It names the change. "Tighten the spacing between form fields to 8px" gives Claude what it needs, whereas "This doesn't look right" does not. Mention design system parts by name, such as "Apply the Card layout pattern."

*Which shortcuts help me inspect the canvas?*
Cmd+Plus zooms in, Cmd+Minus zooms out, and Cmd+0 fits the design to the window. Shift+G toggles the layout guides. Windows users press Ctrl wherever Cmd appears.

*And for quick fixes of my own?*
Layers are the text, shapes, and images in a design. Cmd+G groups them, Cmd+Shift+G ungroups them, and Cmd+X cuts one. Cmd+C copies, Cmd+V pastes, and Cmd+A selects all. Shift+H flips horizontally and Shift+V flips vertically.